**A compile error that comes down to one letter in Go SDK v2**

An `unknown field` or `undefined` error on a beta union field can mean that your code and your Claude Go SDK release disagree about an `s`. Older v2 versions keep the letter and the latest version drops it, so switch spellings. Among fields with no v2 constructor, `OfBetaManagedAgentsMultiagentSelfs` is now `OfBetaManagedAgentsMultiagentSelf`, and `OfBetaManagedAgentsAgentWithOverridess` is `OfBetaManagedAgentsAgentWithOverrides`. The `s` sits mid-name in `OfBetaManagedAgentsModelConfigsEffortBetaManagedAgentsEffortLevel`, now `OfBetaManagedAgentsModelConfigEffortBetaManagedAgentsEffortLevel`. Beta unions also change `OfContainers` to `OfContainer`, with `MessageCreateParamsContainerUnion` staying on `OfContainers`.